**Source Types Compared: `"direct"` and `"scim"` RBAC Groups**

An RBAC Group in a Claude Enterprise tenant has a source type that reflects how it was made, and the Claude platform's organization API places limits on one of these types. A group created via the API, with `POST /v1/organizations/rbac_groups`, receives the source type `"direct"`. A group provisioned by an identity provider has the source type `"scim"`.

The table shows four write operations and the limit that applies to `"scim"` groups in each.

| Operation | Endpoint | Limit for `"scim"` groups |
|---|---|---|
| Change the group's name | `POST /v1/organizations/rbac_groups/{rbac_group_id}` | The group cannot be modified via the API. |
| Add a User | `POST /v1/organizations/rbac_groups/{rbac_group_id}/members` | Membership cannot be modified via the API. |
| Remove a User | `DELETE /v1/organizations/rbac_groups/{rbac_group_id}/members/{user_id}` | Membership cannot be modified via the API. |
| Delete the group | `DELETE /v1/organizations/rbac_groups/{rbac_group_id}` | The group cannot be deleted via the API while a directory is connected. |

Three of these four limits have no condition attached. Renaming a provisioned group, putting a User into it and taking a User out of it are all closed to API callers. The limit on deletion is the only one tied to a circumstance, namely that a directory is connected.

Each of these four restrictions names the `"scim"` source type, so none of them is aimed at the `"direct"` groups that the API itself creates.